The co-owner of a landscaping firm keeps everything in her team's Notion workspace and would like the weekly growth report to land there too.

In Anthropic's Small Business plugin, the growth-pulse skill follows a stored preference of docx, md, notion or canva and delivers the same content in that form. For docx or md, Claude produces a DOCX or markdown file. For notion, it creates a Notion page through the connector at a named destination and never overwrites an existing page. For canva, it creates a Canva Doc through the Canva connector, a new design on each run named with the date, with tables turned into lists. If Notion or Canva is not connected, the skill falls back to the visual artifact, its default HTML page, and Claude is told to say that the missing connection is the reason.